The progress panel of a spreadsheet cleanup tool shows an agent working, then simply flips to waiting with the job unfinished. The tool runs on Managed Agents, and its developer has been searching the earlier events for a reason.

One possible cause is a streaming refusal, meaning that a safety classifier stopped the response for a possible policy violation. In Managed Agents, a refused turn ends and the session becomes idle. The refusal information travels on the `session.status_idle` event in the session's stream, so that is the event to inspect.

When it arrives, the panel should read `stop_reason.type` and `stop_details.type`. If either is `"refusal"`, it shows that the request was declined. `stop_details` can be `null`, even on a refused turn, so the code has to allow for that. This behavior is always on and in beta, for all models, on the Claude API and Claude Platform on AWS.